Marcus shares a Telegram bridge plugin for Claude Code with friends, and each of them has a different bot token. So far they have been pasting tokens into his server file.

A channel entry in `plugin.json` can prompt for the token and hand it to the MCP server. The channel's `userConfig` declares the option, and the server's `env` refers to it with `${user_config.bot_token}`:

```json
{
  "mcpServers": {
    "telegram": {
      "command": "node",
      "args": ["${CLAUDE_PLUGIN_ROOT}/server.js"],
      "env": { "BOT_TOKEN": "${user_config.bot_token}" }
    }
  },
  "channels": [
    {
      "server": "telegram",
      "displayName": "Telegram",
      "userConfig": {
        "bot_token": {
          "type": "string",
          "title": "Bot token",
          "description": "Telegram bot token",
          "sensitive": true
        }
      }
    }
  ]
}
```

The channel's `server` value must match the `mcpServers` key. Because the option is `sensitive`, input is masked and the token goes to Claude Code's credential store. The server reads it as `BOT_TOKEN`.